A 40-line markdown file, rather than new infrastructure, resolved a handful of wrong choices by an AI agent, according to the person who wrote it. The file listed which tools to use, set retry budgets for each phase, and stated "do not skip live call phases." The friction events it addressed included using the wrong tools, misdiagnosing a failure and skipping a validation phase. Twilio's Michael Carpenter, who found them while reviewing Claude Code sessions for his Feature Factory development system, had initially wanted to add orchestration, retry logic or a queue runner.